File text that the application has read from storage goes back to Claude as a string in `content`, tagged with the `id` of the `tool_use` block that requested it. For a request whose `id` was `toolu_01D5E6F7G8H9I0J1K2L3M4N5`, an example reply is:

```json
{
  "type": "tool_result",
  "tool_use_id": "toolu_01D5E6F7G8H9I0J1K2L3M4N5",
  "content": "Here's the content of /memories/customer_service_guidelines.xml with line numbers:\n     1\t<guidelines>\n     2\t<addressing_customers>\n     3\t- Always address customers by their first name\n     4\t- Use empathetic language\n..."
}
```

Directory listings travel the same way. This `tool_result` block is how Claude API memory tool calls are answered on Claude 4 and later models.